**Hi all! I'm working with a Managed Agents agent from Python and would like to see what versions of it exist. Is there a call for that?**

Yes. The beta namespace of the Anthropic Python SDK has `client.beta.agents.versions.list(agent_id, **params)`, which lists an agent's versions through GET /v1/agents/{agent_id}/versions.

```python
versions = client.beta.agents.versions.list(agent_id)
```

It returns `SyncPageCursor[BetaManagedAgentsAgent]`, a cursor-paginated page. Each item has the type `BetaManagedAgentsAgent`, the same type that `client.beta.agents.retrieve` returns. Keep it apart from `client.beta.agents.list(**params)`, which has an identical return type but calls GET /v1/agents and lists agents instead of one agent's versions.